**I keep seeing Claude Opus 5.6 called a "Covered Model." What does that mean for me as an Amazon Bedrock user?**

It means there's a data retention requirement to satisfy before you send the model any requests. Covered Models, Claude Opus 5.6 among them, require 30-day data retention unless you qualify to use them with zero data retention.

On Bedrock, unless Anthropic or AWS has confirmed your account for zero data retention, Claude Opus 5.6 runs only in a data retention mode that keeps prompts and responses, such as `aws_review`. With retention turned off and no such confirmation, Bedrock rejects requests to this model. You turn on 30-day retention by following the instructions on the model's card among AWS's Anthropic model cards. AWS GovCloud (US) differs: there the model is available only with zero data retention, to customers eligible for Enterprise Frontier Safeguards.